DoorDash's approach to finding people who thrive with AI is to give people the tools and see who naturally picks them up, co-founder and CTO Andy Fang said on Office Hours with Boris Cherny. The most "AI-pilled" people tend to find the tools fun, he observed, and they share that enthusiasm with peers, for instance in Slack channels. As a result, finding internal champions for AI had not been that hard, especially on the non-technical side.